**Response time really matters for what I'm building. Do I just grab the most capable Claude model and hope it's quick enough?**

Weigh speed against capability instead. The advice in the recorded evaluation of the Claude Cookbook retrieval augmented generation guide (July 2, 2024) was to choose a Claude model that balances the two. Evaluate the candidates on your specific use case, and pick one that meets your latency requirements while keeping the performance the task needs. A model that is fast but falls short on the task doesn't satisfy that test, and neither does a capable one that misses your latency target. The examples named in that 2024 evaluation were Claude 3 Haiku, Sonnet and Opus.